**Q: I'm scripting some shell jobs against Claude in Amazon Bedrock's Messages API and would love to use `ant`. Which flag makes it sign for `bedrock-mantle`?**

The `ant` CLI doesn't sign requests for the `bedrock-mantle` endpoint, so it isn't the tool for these jobs. Call that endpoint with cURL or with the SDK. In a shell script, cURL can do the signing through its `--aws-sigv4 "aws:amz:us-east-1:bedrock-mantle"` option (shown here for `us-east-1`). In application code, a Bedrock client such as `AnthropicBedrockMantle` in Python or TypeScript targets the same endpoint.

The CLI can call Amazon Bedrock's other endpoint, `bedrock-runtime`, which is the home of the `InvokeModel` and `Converse` APIs.